For a board presentation, the CTO of a real-estate listings site wants a best-case figure for savings on the Claude API. His multipliers come from notes taken at a meetup: one for storing reusable prompt text, one for overnight jobs that can wait.

These are the cache write rates of prompt caching and the batch processing discount, and they need confirming on the Pricing page before he computes any savings ceiling, meaning the most a lever could save. Quoted values, such as 1.25x for a default cache write, 2x for the 1-hour duration and 50% for batch, are current only as of when they were written.

He also needs the cache-read rate from that page, since it differs by model. The resulting ceilings are planning numbers, not results, and ceilings that claim the same tokens must be deflated for overlap.